Maintaining a separate model for every supported language, or running tickets through extensive translation, is what traditional machine learning approaches typically demand of a support operation. A team that needs to serve customers in more than one language and wants neither burden has an alternative. Claude's multilingual capabilities let it classify support tickets across various languages without those steps, and this need is one of the key indicators for routing tickets with Claude.